# Case study: Priya can add a key but isn't ready to attach it

Priya administers an organization on Claude Platform on AWS and is setting up a customer-managed encryption key (CMEK), an AWS KMS key in her company's AWS account that gets attached to a workspace. The IAM principal she signs in with holds four actions:

```text
aws-external-anthropic:AssumeConsole
aws-external-anthropic:RegisterKey
aws-external-anthropic:ListKeys
aws-external-anthropic:GetKey
```

The first lets her sign in to the Claude Console, the second lets her add a key, and the last two let her view keys. None of them covers attaching.

For that step her principal needs `aws-external-anthropic:UpdateWorkspace` or `aws-external-anthropic:CreateWorkspace`, and it also needs three KMS permissions on the key itself: `kms:DescribeKey`, `kms:Encrypt` and `kms:Decrypt`. A colleague suggests adding `kms:ListKeys`. That action, paired with `kms:DescribeKey`, is only for picking the key from a list, which is optional. It is also separate from the `aws-external-anthropic:ListKeys` action that she already has.

While the permissions are being updated, Priya reviews two things that IAM can't fix. The first is the organization's status: the Compliance API must be on, and Anthropic must have approved the organization for Access Transparency, or Anthropic can refuse to attach the key.

The second is the target. Her shortlist has the Default Workspace, a workspace that received a key last month, and a year-old workspace without one. The first two are ineligible. The third is allowed, but its existing data would remain under Anthropic's key, so she chooses a newly created workspace.